**I'm staring at `refused inner TLS handshake` in the proxy log and the line has several fields. Which one matters? (MCP tunnel, Claude Enterprise.)**

Find `tunnel_domain` in that log line and compare its value with what the tunnel's page in claude.ai shows. An Owner (Owner or Primary Owner) opens that page from **Organization settings > Tunnels**, so ask one for the value if you don't hold that role. When the two differ, follow the procedure to correct the wrong tunnel domain or ID. As with any proxy error, apply the change after you edit a setting.